**The rubric passed, and now my user has a question about the result. Where do I send it?**

Our Claude Managed Agents session built a financial model and the grader approved it. The analyst wants to ask why a certain growth rate was chosen.

**Answer:** The same session can take it. In Managed Agents (beta), the final evaluation of an outcome (the target result that a grader scores against your rubric) doesn't end the session's usefulness. Two paths stay open from that point.

The first is to continue it as a conversational session, which suits your analyst's question. The second is to start a new outcome by sending another `user.define_outcome` event, which suits further work that should be graded. The session retains the history of the prior outcome.